For a deploy script at a podcast hosting service, the developer has only a name from a colleague, "Support tools". The calls that give Claude those tools in Slack need an identifier, not a name.

"Support tools" is a Claude Tag Bundle, a named set of access, and its ID starts with `capp_`. Listing the organization's Bundles reveals it. With the Python SDK:

```python
import anthropic

client = anthropic.Anthropic()

bundles = client.beta.organization.claude_tag.bundles.list()

for bundle in bundles:
    if bundle.display_name == "Support tools":
        print(bundle.id)
```

No paging code is required, because iterating over the result fetches more pages automatically as needed. The Enterprise Admin API key in `ANTHROPIC_API_KEY` needs the `read:claude_tag` scope. The Claude Tag API is a beta for Claude Enterprise organizations only.